The operations lead at a bakery wants night staff to be able to ask the shop's assistant "What time is it?" and get an exact answer. His workaround has been to have staff type the time into the chat themselves.

Claude does not have access to real-time information such as the exact current time, so tool use with Claude on Amazon Bedrock is the fit. A tool is a function that the developer's server runs when Claude requests it, and one named `get_current_datetime` can supply the time.

Claude Academy's Amazon Bedrock course shows the outcome. The server returned the tool result "2025-04-03 12:54:00" with status "success", then sent the history and the tool's schema through the course's Python `chat` helper:

```python
text, parts = chat(messages, tools=[get_current_datetime_schema])
```

Claude answered, "The current date and time is 2025-04-03, 12:54:00."